**Self-hosted Agent Proxy blocked by compliance settings**

The self-hosted Agent Proxy (public beta) sits in your network between Claude Code sessions in a self-hosted environment and the services they call. An organization's compliance settings can block it: HIPAA enabled, customer-managed encryption keys (CMEK), and FERPA settings all make the proxy unavailable. When such settings block the proxy, requests fail with a 403 or a 503. The step to take in that case is to contact your Anthropic account team.